**What's the ZDR status of Claude's bash tool? Any caveats?**

The Claude API bash tool is eligible for ZDR (zero data retention). It is a client-side tool run in your own environment: Claude only names a command in a `tool_use` block, and your application executes it in a bash session that you own before returning the output in a `tool_result` block. One caveat comes with the eligibility, which is that restrictions apply to Covered Models. If the model you plan to pair with `bash_20250124` is a Covered Model, those restrictions apply to your use even though the tool itself is listed as eligible.